Moving a computer use integration built on Claude Fable 5.2 or Claude Mythos 5.2 away from Amazon Bedrock can cause requests to be rejected. Amazon Bedrock is the single platform excepted from a rule that these two models follow everywhere else, including Claude Models on Google Cloud (Anthropic managed). The rule concerns one computer use tool version, which both models refuse outside Bedrock: `computer_20251124`.